An insurance-quote explainer has been pinned to Claude Sonnet 4 since launch, and the platform that hosts it still serves that model. A new hire, Tomas, is asked to make it reason through tricky quotes. He read that current Claude models can choose for themselves how much to reason, and he wants to switch that on.

What he read about is adaptive thinking, and Claude Sonnet 4 doesn't have it. Claude Sonnet 4.5, Claude Opus 4.1, Claude Opus 4, and Claude Sonnet 4 have only extended thinking, on platforms that still serve them.

To stay on Claude Sonnet 4, Tomas uses thinking type `"enabled"` and sets a fixed thinking budget in `budget_tokens`, at least 1,024 tokens. Extended thinking is deprecated, so his other option is a model with adaptive thinking, such as Claude Sonnet 4.6.